**Q: Solo dev, side project, zero test suite for model output. How would I even know a preserved-thinking fix helped?**

Count the dropped thinking blocks. Preserved thinking invalidates a `thinking` block when the system prompt, tools or earlier messages change before it's replayed to the Claude API, and the number of blocks dropped is a measurement on its own, with no eval required. Every fix that removes an edit to the history is safe to propose, so you can proceed; just record prominently that no eval exists. Build a minimal eval as the next step for the three kinds of fix that change behavior: a new compaction scheme, dropping thinking at a boundary, and changing what Claude is told or trusts.